The Linear × Claude Managed Agents example is a runnable app that bridges Linear and Claude Managed Agents, Anthropic's hosted runtime for stateful, tool-using agents. It used to sit in the anthropics/claude-cookbooks repository under `managed_agents/linear`, but it has moved. Its home is now the Claude Quickstarts repository, anthropics/claude-quickstarts, in the directory `managed-agents/linear`. The new path spells the parent folder with a hyphen, while the old cookbooks path used an underscore.